Before approving a new tool, a director of research asks a simple question: what standard is the finished report on a newly covered company supposed to meet?

For the initiating-coverage skill in the equity-research plugin of Anthropic's financial-services GitHub repository, the Task 5 (Report Assembly) workflow gives the standard in its last line. It tells Claude to deliver institutional-quality research "worthy of a $1M+ investment decision." Elsewhere the workflow names its benchmark as JPMorgan, Goldman Sachs and Morgan Stanley institutional equity research, and it calls the report the culmination of the work from Tasks 1-4.

The phrase is a quality bar written for Claude. The repository's README states that its agents draft analyst work product for review by a qualified professional, do not make investment recommendations, and leave users responsible for verifying outputs.